**The `certificates` path under a tunnel**

This Tunnels REST API call uploads a certificate authority (CA) certificate to one MCP tunnel on Claude Platform (research preview):

```http
POST /v1/tunnels/{tunnel_id}/certificates
```

`{tunnel_id}` identifies the tunnel that receives the CA. Up to two CA certificates can be active on a tunnel at a time, so a replacement can be registered while the current one is still active. That overlap allows zero-downtime rotation.